A fortune-teller booth at an arcade shows Claude's words on an LED ticker, a few characters at a time. The Go controller already loops over a stream from `client.Messages.NewStreaming`, and the builder needs only the freshly written text from each event.

In the Anthropic Go SDK, that text sits two levels down, so it takes two nested type switches. The outer one inspects the event and picks out `anthropic.ContentBlockDeltaEvent`, an update to a content block. The inner one inspects that event's `Delta` and picks out `anthropic.TextDelta`, whose `Text` field holds the new piece.

```go
for stream.Next() {
	event := stream.Current()
	switch eventVariant := event.AsAny().(type) {
	case anthropic.ContentBlockDeltaEvent:
		switch deltaVariant := eventVariant.Delta.AsAny().(type) {
		case anthropic.TextDelta:
			print(deltaVariant.Text)
		}
	}
}
```

The builder replaces `print` with the ticker's own write function and checks `stream.Err()` after the loop.